**Which picture formats does Claude accept, and can I just pass a link?**

*First project with the Claude API here. My images are already hosted online, a mix of WebP and PNG. Do I have to convert and encode them all?*

Both of your formats are supported: Claude accepts JPEG, PNG, GIF, and WebP. For hosted files, give the `image` content block the `url` source type in place of `base64`, and Claude reads the picture from that address. Two conditions apply. Amazon Bedrock and Claude Models on Google Cloud (Google managed) offer only base64-encoded sources. An organization admin can also block links by turning off **Allow images and PDFs by URL** in the Claude Console, on platforms that have that setting.